# Timeline: the attributes that record a federation issuer's history

An Anthropic federation issuer is a registered external OIDC identity provider. The `anthropic_federation_issuer` data source in the Anthropic Terraform provider exposes timestamps and actor IDs that trace what has happened to one. The stages below follow one possible order.

**Creation.** `created_at` records when the issuer was created. `created_by_actor_id` holds the tagged ID of the actor that created it, prefixed `user_` or `svac_`.

**Updates.** `updated_at` shows the time of the last update, and `updated_by_actor_id` names the actor that made it, in the same tagged form.

**Repeated fetch failures.** Anthropic runs a poller that fetches the issuer's JWKS, the JSON Web Key Set containing its signing keys. When `jwks_polling_disabled_at` has a value, the poller has paused polling for this issuer after repeated fetch failures.

**Recovery.** After the upstream JWKS endpoint is fixed, sending `jwks_polling_disabled: false` via the issuer update endpoint (POST) re-enables polling. One restriction applies to OAuth callers: they cannot send this value when the issuer backs a rule whose scope is anything other than `workspace:developer` or `workspace:inference`. A Console session is required for such issuers.

**Archival.** `archived_at` marks an archived issuer, and `archived_by_actor_id` gives the `user_` or `svac_` ID of the actor that archived it. With `archived_at` set, token exchange is rejected by all rules that reference the issuer.